Marisa is the deputy chief information officer at a public university. The provost wants students and faculty across every college to use Claude, and Marisa must decide what to deploy and who on her staff will run it.

Claude for Education is Anthropic's offering for universities, so it fits an institution like hers. The university's Claude for Education account is set up and managed by people in three roles: Admins, Owners, and Primary Owners. Marisa's team would hold those roles, while students, faculty, and other users work inside the account as ordinary users.

The Claude Help Center keeps separate material for each audience. A getting-started guide serves Admins, Owners, and Primary Owners, and the article "FAQs on using Claude for Education at your university" serves account users.